**Passing strict issuer verification in sandbox-runtime's tests**

In the anthropics/sandbox-runtime repository, `mitm-leaf.test.ts` contains an `openssl verify -x509_strict` test, and the suite's test-only certificate authority (CA) has to be accepted there as an issuer. To achieve that, the CA is built as a v3 certificate with basicConstraints and a subject key identifier, abbreviated SKI. The openssl command that generates it does this through `-addext 'basicConstraints=critical,CA:TRUE'`, `-addext 'keyUsage=critical,keyCertSign,cRLSign'` and `-addext 'subjectKeyIdentifier=hash'`. The certificate that carries these extensions is the tlsTerminate test fixture CA.